Workspaces from another AWS account or another Region can't be named in an Admin API request on Claude Platform on AWS. Each request is limited to your own account's workspaces in the Region that receives it. Keep this in mind when creating or changing a telemetry destination, which sends OpenTelemetry spans to your observability platform. Permission to do so comes from your IAM policy, the request carries an AWS credential signature, and the address to call is `https://aws-external-anthropic.{region}.api.aws`.